`xoxb-` and `xapp-` are the prefixes of two Slack tokens that are easy to confuse, according to Anthropic's Slack × Claude Managed Agents quickstart. The `xoxb-` token is the Bot User OAuth Token, shown on the OAuth & Permissions page, and it is the one `chat.postMessage` needs. It exists only after at least one bot scope is added and Install/Reinstall to Workspace is clicked. The `xapp-` token is the App-Level Token, under Basic Information → App-Level Tokens, and serves only the Socket Mode WebSocket. Calling `chat.postMessage` with it fails with `invalid_auth`.